**Q: I run my shop on Wix, not Shopify. I assume the seo-ai-visibility skill in Anthropic's Small Business plugin can only hand me a spreadsheet to import myself?**

A: No, Wix is a connected path alongside Shopify. Wix exposes a full read/write site API, so the skill's catalog refresh (its bulk pass over product listings) applies a catalog and site refresh directly there, the same way it does on Shopify. The scoring, the ordering of products by revenue and the batch approval gates are identical on both platforms. The spreadsheet route is for stores with neither connection. In that case Claude works from a product CSV export and returns a corrected CSV for the owner to import, with the same scoring and the same rewriting.